**Since when do the `office_agents/google_*` values exist?**

*And do older add-in sessions ever pick one up?*

The Compliance API started recording `office_agents/google_docs`, `office_agents/google_sheets`, and `office_agents/google_slides` on October 5, 2026. These are values of `product_surface`, the field naming the product behind a local session in a Claude Enterprise organization. A session from a Google add-in whose most recent activity fell on or before that date can show plain `office_agents`, the value used when the app was not recorded.

Older sessions can switch. The field is taken from the session's most recent activity, so once the user works in that session again, it changes to the matching Google value. Refresh any stored copy of the field when you sync the session again.